"Which flag turns on reasoning after each lookup?" asks a developer who is wiring a pharmacy shelf-restocking tool to the Messages API with Claude Opus 5.6. She has searched for a dedicated switch and has not found one.

The behavior she wants is interleaved thinking, which means that Claude thinks between tool calls. On the Messages API it is on by default, as part of adaptive thinking. A Python request with adaptive thinking looks like this, where `tools` and `messages` hold her own tool definitions and conversation:

```python
response = client.messages.create(
    model="claude-opus-5-6",
    max_tokens=16000,
    thinking={"type": "adaptive", "display": "summarized"},
    tools=tools,
    messages=messages,
)
```

Setting `display` to `"summarized"` lets her read the thinking in each response. Two models are exceptions to the default: Claude Opus 4.5 and Claude Haiku 4.5 interleave only with extended thinking, which is deprecated, together with the beta.